Everyone in a publishing company passed the end-of-course AI quiz, yet the talent development lead can't tell who is able to use AI in their job. She wants a credential that means something and gives people a next step to aim for.

Anthropic's Enterprise AI Transformation Guide suggests creating certification programs that validate competency while fueling ambition for continued growth. Step 3, "Scale impact," gives two design rules. Credentials should have multiple levels, running from foundational literacy through advanced practitioner status. They should also require demonstrated proficiency through real-world assessments, since the guide regards multiple-choice tests as ones "that prove nothing."

In practice she would define a ladder of levels between those two ends and replace the quiz with assessments in which employees show their skill on real work.